**Q: Kubernetes, self-hosted Claude Managed Agents restore. Where do I find the database name and role, and does the password go in the connection string?**

Look in the server values file. The connection string under `migrate.database.url` names both `<database>` and `<role>`. When that value isn't set, take the string from `database.url`.

Make these adjustments before using it to load the backup:

- Remove any password. The load command asks you for it at a prompt.
- If the string includes a certificate path, change it to point at a copy of the certificate on the machine where you're running the command.
- For the load itself, change the database name to `<database>_restored`, the second database that receives the backup.